**Where does the system prompt go in a version-controlled agent?**

*I expected a YAML file with a long `system:` string, but a coworker's agent for `ant apply` is a `.md` file. How is it split up?*

In that Markdown file, the YAML frontmatter is the Managed Agents agent config, and the body underneath becomes the system prompt. Here is `agents/summarizer.md`:

```markdown
---
name: Summarizer
model: claude-sonnet-5-6
tools:
  - type: agent_toolset_20260401
    default_config: {permission_policy: {type: auto}}
    configs:
      - {name: web_fetch, enabled: false}
      - {name: web_search, enabled: false}
---

You are a helpful assistant that writes concise summaries.
```

The frontmatter sets the name, the model and the toolset, with `web_fetch` and `web_search` switched off for this agent. The final sentence is the prompt. Sync the file with `ant apply agents/summarizer.md` on `ant` 2.18.0 or later.